**Why an IP allowlist write names the whole list**

The beta IP allowlist endpoint in the Claude Admin API has one way to change an organization's list of permitted address ranges: `POST /v1/organizations/ip_allowlist` with the complete list. The request body describes the end state rather than a difference from the current state.

Take a stored list of `198.51.100.0/24` and `203.0.113.0/24`. Adding the IPv6 range `2001:db8::/48` means sending three entries in `ip_ranges`: the two that exist and the new one. A request that carried only the new range would remove the other two. Since every omitted range is deleted, one careless request can block the organization's users and its other systems.

Sending a full list carries a second risk, because the caller builds its list from a read that may be out of date. The field `ip_ranges_version` addresses this. It identifies one stored list, comes back from `GET /v1/organizations/ip_allowlist`, and is required on every write together with `ip_ranges`. When the version sent no longer matches the stored list and the request would change that list, the API answers 409 and saves nothing. The caller then reads again, applies its change to the fresh list, and sends that result.

A write also never lands halfway: it saves all of its changes or none of them. Each range has to be written in the allowlist's entry format. After a successful write, the response holds a new version and the ranges sorted as text, which is not necessarily the order in which they were sent:

```json
"ip_ranges": ["198.51.100.0/24", "2001:db8::/48", "203.0.113.0/24"]
```

Text order places the IPv6 range between the two IPv4 ranges, because `200` sorts after `198` and before `203`.